Will this guidance be needed in one conversation or in many? That question helps a Claude developer decide where to put it. For a one-off job, a prompt is enough, since prompts are conversation-level instructions. For something like a reporting workflow or a set of best practices that recurs across conversations, repeating it each time is unnecessary. It can be created once as a reusable resource that loads on demand, which is an Agent Skill.